**Reference Sheet: Tools in the Pendo Connector for Claude**

The Pendo connector, found in the Claude marketplace at claude.com/marketplace/plugins/pendo, links Claude to Pendo so that product analytics and behavioral data are available in AI environments. Its stated purpose is product and user insights. The connector provides eleven tools, the named operations listed on its marketplace page. Sorted by the wording of their names, they fall into these groups:

| Pattern in the name | Tools | Count |
|---|---|---|
| Ends in `Query` | `accountQuery`, `activityQuery`, `visitorQuery` | 3 |
| Ends in `MetadataSchema` | `accountMetadataSchema`, `visitorMetadataSchema` | 2 |
| Ends in `List` | `segmentList`, `sessionReplayList` | 2 |
| Other names | `guideMetrics`, `list_all_applications`, `pes`, `searchEntities` | 4 |

Spelling differs within the set. Nine of the names are written in camel case, where each word after the first begins with a capital letter, as in `searchEntities`. One name, `list_all_applications`, separates its words with underscores, and `pes` is three lowercase letters.

Accounts and visitors each appear in two tool names: `accountMetadataSchema` and `accountQuery` for accounts, and `visitorMetadataSchema` and `visitorQuery` for visitors. The same two subjects appear in the connector's description, which says that it gives access to visitor and account metadata. That description also covers querying user behavior and analyzing pages, features, and events.